The value `"browser"` in the field `toolset_name` marks a block as part of the Claude API's browser toolset (`browser_toolset_20260801`). Claude writes it on every `tool_use` block with which it requests a browser action. An application handling those calls itself must write it back on every `tool_result`. The fragments show only the fields relevant here:

```json
{"type": "tool_use", "name": "read_page", "toolset_name": "browser"}
```

```json
{"type": "tool_result", "toolset_name": "browser"}
```